**Q: I'm writing messages for failed logins in my Zoom Windows Meeting SDK app. What do the low-numbered login failure codes, 0 through 6, stand for?**

They belong to the login error codes, whose names start with `LoginFail_`. The troubleshooting guide in the partner-built Zoom plugin (anthropics/knowledge-work-plugins, SDK v6.7.2.26830) lists them as follows:

| Code | Name | Meaning |
|---|---|---|
| 0 | `LoginFail_None` | Initial status |
| 1 | `LoginFail_EmailLoginDisable` | Email login is disabled |
| 2 | `LoginFail_UserNotExist` | User does not exist |
| 3 | `LoginFail_WrongPassword` | Incorrect password |
| 4 | `LoginFail_AccountLocked` | Account is locked |
| 5 | `LoginFail_SDKNeedUpdate` | SDK version is unsupported |
| 6 | `LoginFail_TooManyFailedAttempts` | Too many failed attempts |

A locked account (4) and too many failed attempts (6) have separate codes.